**Where must safeguards data be kept?**

Three rules are possible for the safeguards data of a Workspace that retains inference data. The Workspace Policy can skip any External Storage requirement (`optional`), require External Storage while accepting any storage (`required_any`), or limit the Workspace to listed External Storage or storage bound to its user profile (`required_specific`). The rule in effect after an update is logged by the Claude Compliance API in `GET /v1/compliance/activities`, as the `safeguards_storage` field of an `org_workspace_policy_updated` activity, provided the organization is enabled for that member.

```json
"safeguards_storage": { "type": "required_any" }
```